Multi-factor authentication (MFA) is supported for Claude's Microsoft 365 connector with work or school accounts, and it is enforced when the member signs in to connect. An existing Conditional Access MFA policy might not apply to that sign-in, for example if it targets specific applications or has conditions that can skip MFA there. In that case, create a separate policy with no conditions that requires MFA for the two Claude applications.